`wslInheritsWindowsSettings` is the Claude Code managed setting that carries Windows policy into WSL (Windows Subsystem for Linux). On Windows, Claude Code Desktop can run Code sessions inside a WSL 2 distribution. Because the Claude Code process lives in that distribution, it finds managed settings, the organization's policy, through the WSL discovery path, and Windows-only sources don't reach it by default. Deploying this key as `true` through the HKLM registry or the `C:\Program Files\ClaudeCode` file gives WSL sessions the same policy as host sessions.

```json
{
  "wslInheritsWindowsSettings": true
}
```